**Credit token: not a precondition for non-streaming retries**

The credit token that can accompany a Claude refusal is optional as far as non-streaming retries go. The client-side refusal fallback middleware (beta, Claude SDKs) retries every non-streaming refusal, token or no token. When it has a token, it sends it with `mode: "best_effort"`, which means that a failing token doesn't make the retry fail. Streaming differs, since some streamed refusals without a token are returned to the caller.